A user-turn `<system-reminder>` block is the Claude API fallback for operator instructions where mid-conversation `role: "system"` messages in `messages[]` aren't supported by the model or platform. The instruction is written as tagged text inside a user message. For prompt caching it behaves the same as the system-role message. It is weaker on trust, because text in user content can be forged by anything that writes to user-visible input.